At the start of term, a graduate student has a pile of new things to put on his schedule: a thesis committee meeting, a reminder to submit a draft, and a second lab session like one already on his calendar. He uses BusyCal on his Mac and would like Claude to do the entry work.

The BusyCal plugin for Claude, found in the Claude marketplace, has four tools for making calendar items. Tools are the named actions that the plugin offers Claude. They are `create_event`, `create_task`, `create_natural_language_item` and `duplicate_item`.

His committee meeting is an event, which suits `create_event`. The draft reminder is a task, which suits `create_task`. The extra lab session copies an existing entry, so `duplicate_item` fits it. The remaining tool, `create_natural_language_item`, also creates items. All four act through BusyCal on the Mac.